During an all-day session in Claude Code, Ingrid called on nine different saved procedures. After the conversation was summarized to free context, the style rules she had loaded first thing in the morning no longer seemed to be in play.

Those procedures are Claude Code skills, and auto-compaction carries invoked skills forward only within a token budget. After the summary, Claude Code re-attaches the most recent invocation of each skill and keeps the first 5,000 tokens of each. All re-attached skills share a combined budget of 25,000 tokens. Claude Code fills that budget starting from the most recently invoked skill, so older skills can be dropped entirely when many were invoked in one session. Ingrid's morning skill was the oldest, which put it last in line. She can type its `/skill-name` command to invoke it again.